An accounting software vendor's support bot pulls the five closest passages from a vector database for each question. The developer numbers them [1] to [5], pastes them into the prompt, asks for bracketed numbers in the reply, and extracts those with a regular expression that breaks when the format drifts.

This design is a RAG pipeline: retrieval-augmented generation, where fetched passages ground the answer. The Claude API has a feature built for it, called search results. Results from a RAG pipeline are passed as first-class content blocks, and those blocks come with built-in citation support.

Citations in the Claude API return the passages that support each claim, so an answer can be verified and its sources surfaced to users. For the support bot, the change is to send each retrieved passage as a search result content block and retire the numbering scheme and the regular expression.